"Just tell me whether our protections were good enough," a founder of a food-ingredients startup says to her in-house lawyer after a recipe process turns up at a competitor. The lawyer runs the facts through `/ip-legal:infringement-triage`, the infringement-triage skill in the ip-legal plugin of Anthropic's claude-for-legal repository, knowing that it is written not to give that answer.

In trade secret mode the skill tells Claude to flag which protection measures are in place and which are missing, looking at NDAs, access controls, marking, exit interviews and return of materials, and policy and training. It stops there on purpose: "reasonable" is fact-specific, so the triage "does not decide whether the measures were reasonable — it lists them." The lawyer receives an inventory of measures and gaps, and the judgment on reasonableness is left to an attorney.